**`PATH` wrappers and Claude Code background agents**

A wrapper placed earlier on `PATH` than `claude` has no effect on Claude Code background agents. The supervisor process that hosts them, along with its workers, starts Claude Code from a fixed path and doesn't look up `claude` on `PATH`. This affects organizations that require every Claude Code process to start through a corporate launcher, a program that applies sandboxing, network controls, or credential injection. Every background agent bypasses such a wrapper, so configure the launcher through the `processWrapper` setting.